**Trying an `sshHostCommands` entry in `~/.claude/settings.json`**

An `sshHostCommands` entry lets Claude Desktop run your tool to create a remote machine. To try one before distributing it, add it to `~/.claude/settings.json` on your own computer, or `%USERPROFILE%\.claude\settings.json` on Windows. This example is for macOS and Linux:

```json
{
  "sshHostCommands": [
    {
      "id": "devbox",
      "name": "Dev box",
      "command": "acme-dev create",
      "startDirectory": "~/project"
    }
  ]
}
```

`acme-dev create` stands for your tool. `startDirectory` is the folder that Desktop selects on each machine that the command makes.